A broadcast operator wants an indicator in her control panel that changes whenever background masking is switched on or off during a meeting. The Zoom Windows Meeting SDK reports such changes through an event. Alpha channel mode, which gives a mask for removing participant backgrounds, notifies the app through the `IMeetingVideoCtrlEvent` interface. The app implements that interface and overrides `onVideoAlphaChannelStatusChanged(bool isAlphaModeOn)`, whose argument is true when the mode is on. The Zoom plugin's raw video capture guide logs the state:

```cpp
class VideoCtrlEventListener : public IMeetingVideoCtrlEvent {
public:
    void onVideoAlphaChannelStatusChanged(bool isAlphaModeOn) override {
        std::cout << "[ALPHA] Alpha channel mode: " 
                  << (isAlphaModeOn ? "ON" : "OFF") << std::endl;
    }
    
    // ... other IMeetingVideoCtrlEvent methods
};
```

Her developer would update the indicator from `isAlphaModeOn` in place of the log line.